# True or false: four beliefs carried over from Amazon Bedrock

Engineers who know Claude on Amazon Bedrock often bring assumptions to Claude Platform on AWS, the Anthropic-operated offering that uses AWS for authentication and billing. Judge each statement, then read the answer. Bedrock has two integrations, `bedrock-mantle` (Messages API) and `bedrock-runtime` (Converse and InvokeModel).

**"The model ID needs an `anthropic.` prefix."**
False. Claude Platform on AWS takes the bare ID, such as `claude-haiku-4-5`. The prefixed `anthropic.claude-haiku-4-5` is the `bedrock-mantle` spelling. On `bedrock-runtime` the ID is `anthropic.claude-haiku-4-5-20251001-v1:0`, preceded by a `us.` or `global.` inference profile prefix.

**"A valid signature and a Messages API body make a complete inference request."**
False. Claude Platform on AWS also requires the `anthropic-workspace-id` header, on inference requests and on resource requests. The omission is easy to make after a migration, since the header has no role on `bedrock-mantle` or `bedrock-runtime`.

**"I should check the Amazon Bedrock regions list to see where I can deploy."**
False. That list governs the two Bedrock integrations. For Claude Platform on AWS, availability extends to all AWS commercial regions.

**"If a colleague asks for higher rate limits, AWS CloudTrail logs it without special setup."**
True. Rate limit increase request operations are Management events, the class that CloudTrail logs by default. Workspace, external key, telemetry destination, compliance, vault and webhook operations are in the same class. The default does not extend to inference calls, which are Data events. Those need explicit data event logging configuration and incur additional CloudTrail charges.